Whether a refund has already been issued is one of five details that Claude retrieves from PayPal before writing to a customer in a worked example from Anthropic's Small Business plugin. The other four are the transaction's ID, amount, date and status, and the match is made on the customer's email address. HubSpot supplies the customer's background: lifecycle stage, count of prior orders and notes on the contact. Both lookups precede the draft reply in the ticket-deflector skill's refund-request example.